**Just registered my first bucket and it's stuck on "Needs setup"**

*Total beginner with Enterprise Frontier Safeguards. I figured registering was the whole job. What is it waiting for?*

It is waiting for **Test setup** to pass. In Enterprise Frontier Safeguards (EFS), which is in beta, registering a customer-owned bucket and activating it are separate stages, and the Claude Console shows **Needs setup** as long as **Test setup** hasn't passed. For an Amazon S3 bucket, the Admin API reports this stage as `status.type` `pending_configuration`: registered, not yet activated.

After the test passes, and while no workspace uses the bucket, the Console label is **Ready**. The matching Admin API value for Amazon S3 is `available`.